The Abo Fles plugin's Claude marketplace listing includes six entries named after events. `PreToolUse` runs before a tool call, `PostToolUse` runs after a tool call, and `PostToolUseFailure` runs after a tool call fails. `PreCompact` runs before a conversation is compacted and `PostCompact` runs after it is compacted. The sixth, `PermissionDenied`, is listed by name with no description.